**Log out of all devices**

**Log out of all devices** is an option in Claude account settings at claude.ai/settings/account. It is the first step a member takes when a device enrolled in Trusted Devices, the verified-device requirement for Claude Code Remote Control, is lost or stolen. After selecting it, the member signs in again, opens the **Trusted devices** section of the same settings page, and removes the missing device if it's still listed there.